A clinic receptionist helping to refine an appointment-reminder skill has just submitted her review. She asks whether Claude will send back a quick patch or spend a while on the rewrite.

The skill-creator skill, from Anthropic's claude-plugins-official repository, favors care over speed at this stage. It tells Claude that the task is important and that "your thinking time is not the blocker," so Claude should take its time and mull things over.

The suggested method has two passes. Claude writes a draft revision of the skill, then looks at that draft anew and makes improvements to it. Throughout, Claude is asked to do its best to get into the user's head and understand what they want and need. In the receptionist's case, that means working out what she needs from a reminder message before settling on the revised wording of the skill.